Before approving an agent's launch, an operations director at a retailer wants a checklist. Her developers already have a harness, the machinery that runs the agent's loop, and she asks what could still be hard.

Anthropic's Applied AI team lists six challenges that remain in production even with a harness:

- **Hosting and scaling:** where the agent runs, how long a process stays alive, and what scales it.
- **Session management:** where history and progress live, and whether a run survives interruption.
- **Filesystem management:** where the workspace comes from and what happens to it between runs.
- **Execution isolation:** the blast radius if Claude's code is wrong.
- **Credentials:** reaching systems without exposing proprietary information to generated code.
- **Observability:** whether every step can be reconstructed after a surprise.

The list appears in the team's post on building with Claude Managed Agents.